A veterinary clinic's booking portal already holds thousands of pet-owner accounts. When an owner arrives through the new Claude login button for the first time, the developer runs one database query for the email address and attaches the login to whichever row comes back.

Sign in with Claude, a beta service, needs a second check at this point. The lookup itself is right: when the ID token's `sub` (the person's identifier for this app) is new, search accounts by the token's `email` claim, ignoring case. This requires the `email` scope. A database can also match addresses that aren't the same, though, and that could let the owner into another person's account. The portal must therefore treat each returned row as a candidate and compare its address with the `email` claim in application code before using the account.